**The `container` parameter and Agent Skills**

`container` is the Messages API parameter that turns on Agent Skills, which are packages of task-specific instructions and files. It works alongside the code execution tool:

```python
container={"skills": [{"type": "anthropic", "skill_id": "docx", "version": "latest"}]},
tools=[{"type": "code_execution_20260521", "name": "code_execution"}],
```

These Python arguments are passed to `client.messages.create(...)`. Managed Agents is a separate surface: enabling skills through `container` involves no `client.beta.agents`, no `sessions` and no `environments`.